**Decision Guide: Is This Project a Good First AI Pilot?**

Anthropic's Enterprise AI Transformation Guide sets two critical guidelines for picking an initial AI pilot. Both can be put to any candidate project as questions.

**1. Does it hold up against clear ROI (return on investment)?** The guide asks for four things to be measured:

- Potential business impact, stated in specific terms such as cost reduction or time savings
- Technical feasibility
- User receptivity or process disruption
- Resource requirements, counting both technology costs and implementation effort

**2. What happens if it fails?** Priority goes to projects whose failure would cause minimal business disruption. A customer-facing application or a mission-critical process should be avoided as an initial pilot, and the guide applies this advice regardless of potential value. A strong ROI estimate therefore does not offset a poor answer to the second question.

**How many to pick.** Anthropic suggests one or two initial projects. They should demonstrate AI's value, build organizational capability, and span different business functions so that the organization sees how versatile AI is.

**Candidates the guide names.** One is an internal chatbot, which might field common IT and support questions and reduce help desk burden. The other is the deployment of a coding agent like Claude Code, which could accelerate software development and improve code quality across multiple business units. The guide presents these as examples with possible benefits, so either one would still need to be evaluated against both guidelines.